**Q: Scopes for Claude Enterprise group calls?**

The Admin API uses two scopes for groups in a Claude Enterprise (claude.ai) organization, split by HTTP method:

- `read:rbac_groups` for group `GET` endpoints, such as `GET /v1/organizations/rbac_groups`
- `write:rbac_groups` for group `POST` and `DELETE` endpoints, such as `POST /v1/organizations/rbac_groups` or `DELETE /v1/organizations/rbac_groups/{rbac_group_id}`

A scope is a permission on your Enterprise Admin API key, and it has to match the request. A job that only reports on groups needs `read:rbac_groups`. A job that creates, renames or deletes groups needs `write:rbac_groups`. These are separate from `read:members` and `write:members`, which cover members and invites. The read-only `read:org_audit` scope can also call the group `GET` endpoints. Claude Console organizations have no group endpoints.